**Troubleshooting `404` and `400` from the Claude Tag API**

Applies to the beta Claude Tag API, which Claude Enterprise organizations use to manage Claude Tag in Slack. A Bundle here is a Claude Tag resource that holds credentials and domain entries, and a Bundle target records a channel or workspace that a Bundle is attached to.

**Symptom: every endpoint returns `404`.** Look for the header `anthropic-beta: experimental-claude-tag-2026-10-21`. When it is missing, the API behaves as if none of its endpoints existed.

**Symptom: one resource returns `404`.** With the beta header present, check what a correctly formed ID points to. The cause varies by resource:

- *Channel or workspace:* your organization has none with that ID.
- *Bundle:* there is no such Bundle, or another organization owns it. This `404` is returned for a well-formed request even when the request has further errors, so fixing the ID can reveal a different failure.
- *Bundle target:* it is part of a different Bundle, it has been detached, or its channel or workspace is no longer set up in Claude Tag.
- *Credential or domain entry:* it isn't held by the Bundle named in the path.

**Symptom: `400` on an API-issued `id`.** The value is not a valid identifier for that kind of resource.

**Symptom: `400` on one of Slack's own IDs.** These appear in query parameters and under `slack` in request bodies. Three checks apply:

1. Is the first letter right? An `slch_` or `slws_` value, which the Claude Tag API issues for channels and workspaces, fails here.
2. Is everything after the first letter a capital letter or a digit?
3. Is the length 32 characters or fewer?

A "no" to any of them produces the `400`.